**What is the `memory-seed/postmortem-conventions.md` file in the "Ship Your First Managed Agent" workshop for?**

It is a seed file holding a team's postmortem conventions for the workshop's fictional e-commerce on-call scenario. The workshop lives in the GitHub repository anthropics/cwc-workshops and builds an SRE Agent on Claude Managed Agents in four parts. Part 3 adds memory stores, namely team history and the agent's own notebook, so that the agent recognises patterns and follows team conventions. The file's five rules cover blameless wording, time format, one incident per root cause, action item ownership and links to earlier incidents. The workshop is a sample that is not maintained and does not accept contributions.